A complete picture of a product's health takes 5-7 metrics viewed together, according to the metrics-review skill in Anthropic's product-management plugin (knowledge-work-plugins repository on GitHub). The set follows the user lifecycle through six key stages: acquisition, activation, engagement, retention, monetization and satisfaction. The skill's name for this group of measures is L1 metrics, or health indicators.